Whoever completed your organization's setup is the usual recipient of Anthropic's email about a revoked or disabled encryption key on two platforms: Claude Platform on AWS and Claude Models on Google Cloud (Anthropic managed). There, the setup contact takes the place of the members able to manage encryption keys. The email concerns the customer-managed key (CMEK), the key you hold in your own key management service, which can be obtained through the beta Enterprise Frontier Safeguards or through Enterprise Data Controls.